With only partial data on how a study drug moves through the body, a clinical pharmacologist asks what the protocol draft expects. In the clinical-trial-protocol skill (anthropics/healthcare repository), Section 6.1 includes a pharmacokinetics summary for drugs, if known, in four parts:

- Absorption: route-specific bioavailability, Tmax (time to peak concentration), food effects
- Distribution: volume of distribution (Vd), protein binding (%), tissue distribution
- Metabolism: metabolizing enzymes (CYP450 isoforms), active metabolites, drug-drug interaction potential
- Excretion: elimination half-life (t1/2), primary route of elimination (renal or hepatic), renal/hepatic impairment considerations

A pharmacodynamics part, also included if known, covers the dose-response relationship, time course of effect, target engagement biomarkers and duration of action. Both parts carry the "if known" condition, which matters when the pharmacologist's data are incomplete.